**Q: We want our real deploy pipeline behind the Claude Managed Agents async tools tutorial client. What has to change in the Python code?**

Two things need work. First, swap out the placeholder, which only sleeps, checks for a branch and returns a string:

```python
def run_deploy(tool_input: dict[str, object]) -> str:
    time.sleep(2)
    if "branch" not in tool_input:
        raise ValueError("branch is required")
    return "Deployed to staging."
```

Put your own deployment code in its place. Keep the surrounding logic that turns an exception into a `user.custom_tool_result` with `is_error` set to `True`, since a call remains open until it receives a result.

Second, add failure handling, for example for an event stream that ends early. Also remember that the client doesn't check permission outcomes, so it suits only tools on `always_allow`, the default for custom tools created through the API. Managed Agents is in beta.